**Fable and Mythos models: do Agent Skills work on them? Including the preview one?**

Yes, including `claude-mythos-preview`. Seven Claude models across these two families support Agent Skills, the modular packages of instructions, metadata, and optional resources that Claude uses automatically when relevant.

In the Fable family, the supported models are `claude-fable-5-2`, `claude-fable-5-1`, and `claude-fable-5`. The Mythos family has four: `claude-mythos-5-2`, `claude-mythos-5-1`, `claude-mythos-5`, and `claude-mythos-preview`. Support isn't limited to these families, since a number of Opus, Sonnet, and Haiku models, such as `claude-opus-5-6`, `claude-sonnet-5-6`, and `claude-haiku-5-5`, can use Agent Skills too.